A commerce agent can render the wrong UI component, exceed an item cap, or leak an internal identifier into text the user reads, and its eval suite should have cases that catch each of these. The same set of tests should also exercise timeouts and empty results. This category is named interface evaluations, one of five types of eval case in "A guide to the anatomy of effective commerce agents," which Anthropic published on September 2, 2026.